**Unpublishing a server does not erase it**

A publisher who wants a Model Context Protocol (MCP) server to stop showing up in discovery can hide it, but cannot erase it: the MCP Registry (in preview) keeps server metadata as a historical record and never removes it permanently. Unpublishing is therefore a change of status. The value to set is `deleted`, and the command that sets it is `mcp-publisher status`:

```bash
mcp-publisher status --status deleted --all-versions --message "Project archived" \
  io.github.my-username/my-server
```